# Design Note: Retiring Finished Dreams on Google Cloud (Anthropic Managed)

**Goal.** Our service runs dreams, which are asynchronous Claude API jobs that read a memory store and past sessions and write a reorganized store. We want the default list of dreams to stay short, so a scheduled task archives those that are `completed`, `failed` or `canceled`.

**Request.** We reach Claude through Google Cloud (Anthropic managed). The project and workspace are part of the URL, the token comes from gcloud, and the POST has no body:

```bash
curl https://claude.googleapis.com/v1/projects/$ANTHROPIC_GOOGLE_CLOUD_PROJECT/locations/global/workspaces/$ANTHROPIC_GOOGLE_CLOUD_WORKSPACE_ID/invoke/v1/dreams/$DREAM_ID/archive \
    -X POST \
    -H 'Content-Length: 0' \
    -H 'anthropic-version: 2026-10-21' \
    -H 'anthropic-beta: dreaming-2026-04-21' \
    -H "Authorization: Bearer $(gcloud auth application-default print-access-token)"
```

**IDs.** Archiving is a one-way step, and the dream will no longer show in the default list. We save each `drm_...` ID before the call, since an archived dream is still retrievable by ID.

**Logging.** The call returns the `BetaDream` object, and we record three things from it:

- The `memory_store_id` values in the `inputs` and `outputs` arrays, whose entries look like `{"memory_store_id": "...", "type": "memory_store"}`.
- The `output_behavior` object, for example `{"type": "create_new"}`.
- The token counts under `usage`: `input_tokens`, `output_tokens`, `cache_creation_input_tokens` and `cache_read_input_tokens`.

**Risk.** The Dreams API is a research preview whose shapes can change without the deprecation period given to stable endpoints. All request building and response parsing therefore sits in one module, which limits the code that we must edit after a change.